An unchanged prompt can show a token count roughly 30 percent higher after a switch from `claude-opus-4-6` to `claude-opus-4-7`. The exact rise depends on content and workload shape, so the reliable step is to recount against the planned model through the Claude API's token counting endpoint, `messages/count_tokens`, and to stop relying on figures from earlier models. The cause is the newer tokenizer used by Claude 4.7 and later models and by Claude Mythos Preview.